**Q: I'm designing an MCP extension and I'm unsure who has to do what once its capability is declared. Will there be rules for this?**

Such rules are planned under the name "extension contract." The Model Context Protocol (MCP) roadmap last updated on 2026-11-16 assigns this deliverable to the SDK Working Group together with the Core Maintainers. It would cover five matters:

- Which role an extension binds (host, client, server or agent), and what each does when the capability is declared
- What SDKs must support natively
- How extensions are packaged
- Capability additions handled as versioned changes to the extension
- Auth treated as its own area

The contract belongs to the "Improved SDK Developer Experience" priority area. Like other roadmap items, it is not a firm commitment and may be delivered differently or deferred.